**Helm chart plus AppRole: what path goes in `secret_id_file`?**

It depends on the key name in your Kubernetes Secret. The server Helm chart for self-hosted Claude Managed Agents mounts every key of one Secret as a file under `/run/cma-server/extension-files/`. To log in to HashiCorp Vault with `approle`:

1. Store the secret ID in a Secret in the server's namespace.
2. Put that Secret's name in the chart's `server.extensionFiles.secretName`.
3. Point `approle.secret_id_file` at the mounted file.

For a key named `secret-id`, the login part of the `secret_store` section reads:

```yaml
  approle:
    role_id: <role-id>
    secret_id_file: /run/cma-server/extension-files/secret-id
```

The `kubernetes` login method isn't an alternative under the chart, since the chart gives the server's pods no service account token.